Project lifecycle activities in the Claude Compliance API's Activity Feed, namely `claude_project_created` and `claude_project_deleted`, remain visible after the project itself is gone. They are the records to reconcile against when a project ID returns 404. One gap applies: a project deleted by your organization's retention policy gets no `claude_project_deleted` activity, so the absence of that activity does not show that the project still exists.